`shopping_agent_sdk`, the Claude Agent SDK runtime of the shopping agent in `anthropics/commerce-agents`, leaves out three features that the Messages API runtime applies, and each has an alternative. Memory extraction is not applied; the host calls `toolset.memory`. The `thinking_mode` setting is not applied; effort is passed as `options.effort`. Nor is `enable_web_search`; the host adds the CLI's web tool to get web search.